**Why do people recommend cache keep-alive pings for Fable and Mythos models specifically?**

Because of what a prompt cache read costs there. The rate depends on the Claude model:

| Models | Cache read vs. base input price |
|---|---|
| Claude Fable 5.2, Claude Fable 5.1 and their Mythos counterparts | 0.025x |
| Claude Opus 5.6, Claude Opus 5.5, Claude Sonnet 5.6, Claude Sonnet 5.5 | 0.05x |
| Other models | 0.1x |

At 0.025x a read is nearly free, and a miss is far more expensive relative to a hit. A keep-alive, which is the previous request re-sent with `max_tokens: 0` before the 5-minute entry expires, bills only that read. Spending so little to avoid a miss usually costs less on those models than the 1-hour TTL's 2x write, unless pauses regularly approach an hour.